Rafael is cleaning up after a retired internal service at his insurance firm. Its callback endpoint may still be registered with the Anthropic organization, so he wants to see the registered endpoints and drop the dead one. He plans to reuse a helper that he typed for `SyncPageCursor` results.

That helper needs a second look. In the Anthropic Python SDK, the beta method `client.beta.organization.webhooks.list(**params)` calls GET /v1/organizations/webhooks and returns a `SyncPage[BetaOrganizationWebhookEndpoint]`. This is a different page class from the `SyncPageCursor` that the connector and telemetry destination list methods return. To remove an endpoint, `client.beta.organization.webhooks.delete(webhook_endpoint_id)` calls DELETE /v1/organizations/webhooks/{webhook_endpoint_id} and returns a `BetaDeletedOrganizationWebhookEndpoint`.

```python
# client is an Anthropic Python SDK client
endpoints = client.beta.organization.webhooks.list()
deleted = client.beta.organization.webhooks.delete(webhook_endpoint_id)
```